**Does the reasoning behind a tool call outlive the next question?**

Not on a model that retains thinking only for the current turn. Say Claude reasons before looking up an order, reasons before checking shipping, then reasons once more and replies. When the customer writes back with text rather than a tool result, all three thinking blocks leave the context, the two pre-tool ones included. This is stripping of earlier thinking. Claude Haiku 4.5 does it by default, and so do Claude Opus 4, Claude Opus 4.1, Claude Sonnet 4 and Claude Sonnet 4.5 if a platform still serves them. Thinking block clearing changes the default.